**Is there something in the Claude marketplace that helps with picking a hotel? A friend mentioned Tripadvisor, but I don't know what it actually is.**

Your friend is thinking of the Tripadvisor plugin, which is listed in the Claude marketplace under the tagline "Find your perfect hotel based on Tripadvisor reviews". It is a server that gives Claude tools for querying Tripadvisor's hotels data. According to the listing, those tools let Claude search for hotels in an area and look up information about them, including reviews and review ratings, so that a person can choose a place to stay with other travelers' opinions in view. The listing page has an "Add to Claude" link.